**The MCP Connector's two halves (Go SDK, beta)**

The MCP Connector, a beta Claude API feature, needs two parts in each `client.Beta.Messages.New` request made with the Anthropic Go SDK. `MCPServers` declares the server. A `BetaMCPToolsetParam` in `Tools` refers to that server through `MCPServerName`. Both parts must be present, and both must name the same server.

```go
MCPServers: []anthropic.BetaRequestMCPServerURLDefinitionParam{
    {URL: "https://mcp.example.com/mcp", Name: "my-server"},
},
Tools: []anthropic.BetaToolUnionParam{
    {OfMCPToolset: &anthropic.BetaMCPToolsetParam{MCPServerName: "my-server"}},
},
```